**Q: With a generic proxy in front of Claude Code, I'd expect to maintain a list of beta headers and body fields to let through. Will I have to keep that list current with Claude apps gateway too?**

You won't. Claude apps gateway is Anthropic's own gateway for Claude Code, and it is tested together with every Claude Code release. It passes along the `anthropic-beta` values and the request fields that Claude Code sends, so operators don't keep a separate allowlist of them. This matters because Claude Code expects any gateway to forward certain headers and body fields, and some things stop working when they're stripped.